Matt Pocock's Skills, a Claude marketplace plugin, assigns a specific remedy to each failure mode that its listing identifies in work with AI agents. For misalignment, the remedy is grilling, a session that stress-tests the developer's thinking and clarifies intent before building starts. For verbosity, the remedy is to build domain language, which the plugin does via `CONTEXT.md` and ADRs.